**What the `efs-2026-10-01` beta value unlocks**

Without `efs-2026-10-01` in `betas`, the Anthropic Terraform provider does not read a Workspace's settings for human review, safeguards storage and transcript storage. With it, the `anthropic_beta_workspace` data source reads them as `human_review`, `safeguards_storage` and `transcripts_storage`. The second is included even when the organization lacks External Storage; the other two have a value only if their feature is enabled. All three sit under the read-only attribute `inference_data_privacy`.

```hcl
data "anthropic_beta_workspace" "ws" {
  workspace_id = var.workspace_id
  betas        = ["efs-2026-10-01"]
}

output "privacy" {
  value = data.anthropic_beta_workspace.ws.inference_data_privacy
}
```